**When no short Operations page appears**

A run can end without the daily file `operations-short-<site>-<day>.html` being produced. One failed pre-write check is enough, for example a Month view on the last day that differs from the full page's month. Claude is instructed to report both facts in its reply: that the short page was not written, and why. This rule belongs to the morning-plant-pulse skill in the Claude for Manufacturing plugin.